**Q: A subagent running in its own git worktree refused a git command that works fine in my main Claude Code session. Why the difference?**

Claude Code 2.1.326 (November 16, 2026) added that restriction for subagents isolated in a worktree. They were changed to refuse some git commands in Bash, namely ones that can rewrite branches shared with your own checkout. The refusal applies in any repository, so it says nothing special about how yours is set up.

Sessions were not affected by the change, which explains why the same command still runs in your main session. Only the worktree-isolated subagent refuses it.